Fiverr's MCP, listed in the Claude marketplace, helps users find and hire freelancers from a conversation with Claude, but it does not handle payment. All payments and project checkout happen on fiverr.com, not inside the MCP. A user can search for talent, read reviews and browse pricing through the MCP, then goes to fiverr.com to check out and pay.